**Roadmap check: four early choices for Sign in with Claude that depend on next year's plans**

A studio that makes a desktop audio editor wants to offer signing in with Claude, a beta feature whose endpoints and behavior can still change. Before anyone opens the Claude Console, the founders compare the setup with their roadmap.

**Will the product need Linked billing?** Today the editor has no server, which makes a public client the natural fit: it sends no credential and has no client authentication to configure. Linked billing, however, is open only to confidential clients, whose back end authenticates the app using a client secret or a client assertion (`private_key_jwt`, a signed JWT). If that feature is planned, the studio should choose a confidential client and run a server.

**Could a second app be added later instead?** That carries a cost. One person gets a different user identifier, `sub`, in each OAuth app, so spreading sign-in over two apps can leave a customer with two accounts. A single production app should carry sign-in for the integration's whole life.

**Is a connector planned?** It doesn't require another app. The **Redirect URI**, where the browser lands after sign-in, can point to the product or to a connector's authorization server. One is entered at creation, and a differing one is added on the **Settings** tab and confirmed with **Save changes**.

**Where will the app be registered?** The studio's only access to Claude is through a cloud platform. It must therefore set up a separate organization on the first-party Claude API (`api.anthropic.com`) and create the OAuth app there.